**Adding a tool at the end of `tools` doesn't touch the existing entries, so it must be harmless to earlier reasoning. Correct?**

That holds only for a deferred tool. With preserved thinking, which the Claude API applies on models such as Opus 5.5+ and Claude Fable 5.2, each `thinking` block's signature records the set of `tools` in force, and a regular tool appended later changes that set. Never append a non-deferred tool mid-conversation. A tool marked `defer_loading: true` that nothing has referenced yet sits outside the prefix the API compares, so appending it is safe. Announce it afterwards with a `tool_addition` block in an appended `role: "system"` message (beta `mid-conversation-tool-changes-2026-07-01`).